Your Anthropic account team is the contact for Enterprise Frontier Safeguards (EFS) approval of a whole-application user profile on Claude Platform, meaning the one profile that covers an entire application. Ask them both to request approval and to follow up on it. Organizations without an account team contact the Anthropic sales team instead, at https://claude.com/contact-sales.